**If I close the matter I'm currently working in, the corporate-legal plugin leaves it marked as active until I pick another one, right?**

No. In Anthropic's claude-for-legal repository, `/corporate-legal:matter-workspace close <slug>` resets the pointer when the matter being closed is the active one. The `Active matter:` line in the practice-level CLAUDE.md becomes:

```
Active matter: none — practice-level context only
```

That reset is the last of four steps. Claude begins by confirming that `matters/<slug>/` exists. Next it adds a "Closed" entry carrying today's date to `matters/<slug>/history.md`, the matter's event log, and after that it moves the whole folder to `matters/_archived/<slug>/`. The fourth step applies only when the closed matter was the active one.